Five values of the effort parameter apply to Claude Opus 4.8:

- `low`
- `medium`
- `high`
- `xhigh` (extra high)
- `max`

The parameter tunes Claude's intelligence versus token spend. A developer uses it to trade capability away in return for faster speed and lower costs, and can experiment across the levels to adjust token usage and intelligence further.